Transcript-primary scenarios, in the Brand Voice plugin's confidence scoring methodology, are cases where brand guidelines are generated primarily from conversational sources and no AUTHORITATIVE documents are available. Voice Attributes derived from 5+ transcripts then rate Medium, not Low. A Messaging Framework built from consistent patterns across 5+ calls also rates Medium. In the aggregate calculation, the Language Patterns weight rises from 10% to 20%, with 10% subtracted from Voice Attributes. The guideline metadata carries the note "Guidelines generated primarily from conversational sources — team review recommended to formalize." Brand Voice is a Tribe AI plugin for Claude Cowork.